`client.beta.memory_stores.memory_versions.redact` is the Python SDK method that stands in for removal on Memory Versions in Managed Agents (beta); Go names it `client.Beta.MemoryStores.MemoryVersions.Redact`. A Memory Version has no `delete` and no `archive`. Memories themselves follow a different rule: `client.beta.memory_stores.memories.delete` exists, but they have no `archive` method. Memory store calls use the `agent-memory-2026-07-22` beta header, which the SDK sets.